A job board's developer is sizing a worker pool that will rewrite thousands of postings in plain language. She reaches Claude with the OpenAI SDK pointed at `https://api.anthropic.com/v1/`, and she guesses that this route has a separate allowance of its own.

The traffic goes through Anthropic's OpenAI SDK compatibility layer, and its rate limits follow Anthropic's standard limits for the `/v1/messages` endpoint of the Claude API. Those standard limits are the numbers to plan the pool around. While the job runs, her code can read the `x-ratelimit-remaining-requests`, `x-ratelimit-remaining-tokens` and `retry-after` headers, which are fully supported. The limits themselves appear in `x-ratelimit-requests` and `x-ratelimit-tokens`, because OpenAI's `x-ratelimit-limit-requests` and `x-ratelimit-limit-tokens` headers are not returned. The layer is meant mainly for testing and comparing models, so a lasting pipeline is better built on the native Claude API.